`code_execution_20260521` is the code execution tool version to consider when a project migrates from Claude Opus 4.1 to Claude Opus 5.6 and still uses `code_execution_20250522`. The upgrade is a suggestion. That sets it apart from the text editor tool change in the same migration, which is required because Claude Opus 5.6 accepts only `text_editor_20250728`.